A CFO was caught off guard last year when a software renewal arrived at a higher price. Legal had reviewed the clause, found it enforceable and ranked it near the bottom of the memo. She wants such terms to stand out next time.

The saas-msa-review skill in the commercial-legal plugin of Anthropic's claude-for-legal repository anticipates this. It rates each SaaS-specific finding on two axes, legal risk and business friction. According to the skill, data-exit, auto-renewal and price-escalation findings are the ones most likely to be 🟢 on the legal axis (Low) and 🔴 on the business axis (Blocks deals, the top level). The clause is enforceable, yet it is the reason a customer can't leave or a renewal surprises finance. The skill tells Claude to surface these findings at the business-friction severity instead of the legal one.